After an afternoon spent working out which parts of a file were typed by people, Amara wants to spare the next reader. She plans to leave a note above each block saying whether a person or a machine wrote it.

The CLAUDE.md in anthropics/anthropic-sdk-typescript, the repository of Anthropic's TypeScript SDK, tells contributors not to do this. A comment that marks code as hand-written or as generated should not be added. The rule also covers existing comments of that kind: a contributor removes one from a block they are already editing.

Amara leaves her notes out, and she deletes an old marker comment that sits in the block she is changing. The guide's way to establish ownership is git history: diff the file against the SHA in the latest `Stainless-Generated-From: <sha>` trailer, where lines appearing only on her side are hand-written.